**Session deletion through the API in self-hosted Claude Managed Agents**

Deleting a session through the API removes the session and its history from your database in self-hosted Claude Managed Agents. The server still keeps the session's ID, and it can refuse the delete while the session is running. Until you delete them, sessions and their history stay in the database. Age never causes the server to delete a session, whether the session is archived or not.